A developer tunes a request for the primary Claude model, then adds a loop that forwards it elsewhere after `stop_reason: "refusal"`. One check remains: whether those same settings suit the model that takes over. They must, and the developer may need to change some of them for the retry. The reason is that the second model puts the retried request through its usual validation.